**Checking nexus status, jurisdictions and conversion rates in Claude**

For nexus status, a list of jurisdictions or currency conversion rates from Anrok, Claude has one tool each. Nexus status comes from `get_nexus_status`, jurisdictions from `list_jurisdictions`, and conversion rates from `get_currency_conversion_rates`. The three are among the 24 tools of the Anrok plugin, the Claude marketplace listing described as "Read and update Anrok tax data".